A research read, in the pre-meeting skill of Anthropic's Claude for Financial Advisors plugin, is a subagent's pass through an asset manager's published research on a meeting topic. Each one returns Entries and Sources. The Sources lines are placed as written, one per research piece, under the "Sources and as-of" line of the Data Note, which is the part of the prep doc that records provenance. The read's `notes` have a different audience: they are addressed to Claude and are kept out of the prep doc.